A knitting-pattern assistant on Claude Sonnet 5.5 loads a stitch-conventions file into its opening instructions, and staff edit that file mid-conversation. It also slips a sizing reminder into each turn and strips it afterwards. The developer wants to move the file elsewhere and remind less often, treating both as plumbing.

Both habits do break preserved thinking, the check that a replayed `thinking` block still matches the `system` prompt, `tools` and messages that preceded it. The proposed repairs are not plumbing, though. Moving a file out of `system` and sending fewer reminders each change what Claude is told or trusts, so they are not behavior-preserving, unlike most fixes for this check. The developer runs both against the project's eval, test suite or outcome checks. If a change of this kind is a safety fix, it goes ahead without waiting for the eval.